A backend developer has handed a large code migration to many agents at once, and partway through she halts the run. She dreads launching the whole job again from the beginning. She is using a workflow, the feature that lets Claude Code split a big job across many agents, and she doesn't need to start over. Since the week of December 7–11, 2026, a workflow can be picked back up. To do it, she opens `/workflows` in Claude Code and presses `p`. The same key applies in both cases that Anthropic's December 12, 2026 changelog describes: when the workflow fails, and when the user stops it, as she did.